**Why pairing notes and tool calls by count breaks**

Zipping a list of Claude's notes with a list of tool calls will mislabel steps, because Claude Mythos 5.1 and other supported models can leave any call without a note and never write more than 1 per call. Position is the reliable link in the Claude API: the note is the `thinking` block directly before its `tool_use` or `server_tool_use` block, and reasoning, when present, comes earlier. These optional notes are progress updates, a beta feature.